Rowan, Rocket Money's text-message financial assistant built on Claude, is meant to spare users from dashboards and graphs. Chase Adams, the company's VP of AI Engineering, told Anthropic: "I don't want to make anyone open a dashboard or read a graph." He said Rowan should be the thing that notices a subscription a user forgot about, or flags a charge that looks off, and simply tells them.